**Raw codes on a customer's screen**

A user of Kenji's writing assistant sends a screenshot that reads `cloud_credential_error` and asks what it means. Kenji's app, built on the TypeScript Agent SDK, prints `error_category` straight from `subagent_retry`, the object sent on `tool_progress` messages while a subagent waits out an API error backoff (Agent SDK v0.3.214 or later).

That value is a token for picking your own wording, not display text. It can be `rate_limit`, `overloaded`, `authentication_failed`, `server_error`, `cloud_credential_error` or `unknown`. Later releases can add values, so anything unrecognized should be handled like `unknown`.

```typescript
const text: Record<string, string> = {
  rate_limit: "Rate limited, trying again shortly",
  overloaded: "The service is busy, trying again",
  authentication_failed: "Authentication failed",
  server_error: "Server error, trying again",
  cloud_credential_error: "There is a problem with the cloud credentials",
  unknown: "Something went wrong, trying again",
};
const label = (category: string) => text[category] ?? text.unknown;
```